**Do I still need the `cache-diagnosis-2026-04-07` header to get cache diagnostics? It's hardcoded in our HTTP client.**

No. Cache diagnostics left beta on the Claude API on September 23, 2026, and the `cache-diagnosis-2026-04-07` beta header stopped being required on that date. What opts a Messages request in is the `diagnostics` object in the request body. For the first turn of a conversation, that part of the body looks like this:

```json
{
  "diagnostics": {"previous_message_id": null}
}
```

Your hardcoded header does no harm, since requests that still send it work as before. You can remove it whenever convenient. Check that your client actually sends the `diagnostics` object, though, because the header alone does not make the API store a fingerprint for the request.